**Decision guide: which OKX-Global-ATK-Simple capability fits the question?**

OKX-Global-ATK-Simple is a Claude plugin whose OKX connector reads data from the OKX crypto exchange. The kind of question being asked points to the part of the connector that applies.

**When the question is about a market's numbers**, use the market data queries. These return real-time prices, mark/index prices, order books, candlesticks, funding rates and open interest, and they include 70+ technical indicators. Coverage spans spot, perpetual swaps, futures, options and tokenized stocks.

**If no particular market has been chosen yet**, start with screening. The connector can screen the market for top movers and for OI anomalies, where OI stands for open interest.

**For a view of top traders**, turn to smart-money tracking. The connector tracks smart-money signals that come from top traders.

**Where yield is the concern**, explore the product information. Yields and terms are available for Dual Investment, which is the structured product the listing names, and for three earn offerings: flexible savings, on-chain staking and lending.

**Questions about the user's own holdings** belong to portfolio monitoring, which works via OAuth and covers balances, positions, earn holdings, transaction history and fees.

Earn appears twice in this guide. Exploring earn offerings concerns their yields and terms, whereas earn holdings are part of the user's own OKX portfolio.